A manufacturer connects Claude to its parts database through two machines, and its infrastructure team issues the TLS certificate itself. A new developer expects one of the machines to refresh the certificate on its own schedule and is looking for that job so she can monitor it.

That expectation belongs to a different arrangement. For an MCP tunnel on several Docker Compose hosts in Claude Enterprise, renewal depends on who issues the server certificate.

When the tunnel's setup component issues it, only the first host (the one set up first) renews it, about every 60 days, and the new files are copied to added hosts. When the organization issues the certificate, as the manufacturer does, it renews its server certificate on each host. The developer therefore plans renewal for both machines, treating each one as a place where the team's certificate has to be renewed.